A security consultancy runs an internal vulnerability-triage tool on Claude Platform. Its organizations are enrolled in several Anthropic access programs, among them the Cyber Verification Program. The developer wants to add Anthropic's enterprise safeguards program and is unsure whether the enrollments conflict.

Some might. Enterprise Frontier Safeguards (EFS, in beta) can't be combined with certain Anthropic access programs. The way to find out is to tell the company's Anthropic account team, or Anthropic support, which programs its organizations use. Support is described at https://support.claude.com/en/articles/9015913-how-to-get-support.

One combination is confirmed: EFS works together with the Cyber Verification Program, so that enrollment isn't an obstacle. For the others, the developer should list each program and raise them before applying, because the Verification Portal, Anthropic's application site, can accept an application from an organization that can't use what it applies for.